**An `allow` event that your client didn't send**

Seeing an `allow` confirmation among the events of a Claude Managed Agents session doesn't show that your client granted it. With async tools on, the agent calls tools from scripts, and a script holding a Developer API key or a Claude API access token can confirm its own call. So when a custom tool call marked `"ask"` comes up for execution without a local approval, the client declines to run it and replies with a `user.custom_tool_result` whose `is_error` is `True`. In Python, the check relies on a set of call IDs, filled with `approved.add(call.id)` whenever the client itself allows a call.